**`developerModeEnabled` (Claude Desktop v2.37337.1)**

`developerModeEnabled` is an admin setting that was added in Claude Desktop v2.37337.1 on 2026-10-13. It lets administrators turn off Developer Mode and block users from installing extensions from a folder. Although it was announced among the changes for third-party (3P) deployments, the setting applies on standard deployments as well.